Halfway through each lesson, a piano practice app adds an instruction telling the model to be stricter. The OpenAI API permits such messages anywhere in a chat. Sent to Claude through the OpenAI SDK compatibility layer, which lets an OpenAI SDK call the Claude API, they lose their position.

```python
messages=[
    {"role": "system", "content": "You coach pianists."},
    {"role": "user", "content": "How was my scale?"},
    {"role": "developer", "content": "Be stricter now."},
]
```

The layer collects every `system` and `developer` message, joins them with one newline (`\n`) between them, and places the result in the top-level `system` field before all messages. Here that string is `"You coach pianists.\nBe stricter now."`. This relocation is called hoisting. The `content` of both roles is fully supported but hoisted, and `name` is ignored. To add instructions partway through a conversation, use mid-conversation system messages in the native Claude API.